`span.model_request_end` reports that a model inference call has completed in a Claude Managed Agents (beta) session. Its counterpart, `span.model_request_start`, reports that the call started, so the two enclose the call. The token counts come with the end event, in a field whose spelling varies by SDK language:

| SDK language | Field |
| --- | --- |
| Default name | `model_usage` |
| Java, PHP | `modelUsage` |
| C#, Go | `ModelUsage` |